`display: "summarized"` is the Claude API thinking setting that returns summary text for a thinking block. On Claude Opus 5.6 and Claude Sonnet 5.6, that text arrives only when the thinking block ends. The timing is one of the changes that Opus 5.6 makes relative to Claude Opus 5.5, and it applies equally to Sonnet 5.6 as the successor to Claude Sonnet 5.5.